Which AWS identity should a car-wash chain's developer sign in with to connect an S3 bucket for its membership chatbot? The company has a general-purpose role and prefers to write its own policies.

Setting up Enterprise Frontier Safeguards (EFS, in beta) on Claude Platform on AWS requires the IAM principal that you sign in with to have permission to set up storage. There are two routes:

- Use the `AnthropicFullAccess` policy, which includes that permission.
- Write your own policy that allows the required `aws-external-anthropic` actions on `Resource: "*"`.

The required actions are `RegisterAccountExternalStorage`, `ActivateAccountExternalStorage`, `GetAccountExternalStorage`, `ListAccountExternalStorages`, `UpdateAccountExternalStorage`, `DeregisterAccountExternalStorage`, `GetAccountPrograms`, `GetAccountWorkspacePolicy`, `UpdateAccountWorkspacePolicy` and `UpdateComplianceSettings`. Allow them even if the "IAM actions for Claude Platform on AWS" page doesn't list them. A custom policy also needs console, workspace, key and AWS STS actions for the rest of setup.